**When is the 1-hour Claude prompt cache actually worth its higher write price?**

Only in one window: when requests sharing a cached prefix start between 5 and 60 minutes apart. A write with the 1-hour TTL (time to live) costs 2× the base input price, and that pays off only where a 5-minute entry would have expired before the next read.

Typical cases are a user who answers after 20 minutes, an agentic side-task that takes more than 5 minutes between reads, or a single generation running beyond 5 minutes.

```json
"cache_control": {"type": "ephemeral", "ttl": "1h"}
```

On Claude Fable 5.2 / 5.1 and Claude Mythos 5.2 / 5.1, a `max_tokens: 0` keep-alive on the 5-minute TTL usually beats it even in this window.